Persist is stage five of the Zoom Phone lifecycle in the phone skill of the Zoom plugin, a partner-built Claude plugin in Anthropic's knowledge-work-plugins repository on GitHub. It consists of two tasks. The app saves event snapshots, using `callId` as the key. After the call has completed, the app reconciles those snapshots to the call history or call element records. Persist comes between Engage, where events are received, and Post-call.